**I added permission relay to my Claude Code channel, sent a message, and no approval prompt ever showed up remotely. What did I miss?**

Check which mode the session is in. Permission relay forwards a permission dialog to your channel (a research preview MCP server that pushes events into Claude Code), so a dialog has to open before there's anything to forward. In auto mode, the classifier decides the `reply` tool call in your place, no dialog opens, and the remote side has nothing to answer. Once the session is running, press `Shift+Tab` until the status bar reads `⏸ manual mode on`, then send your test message again.